Evals for Claude-powered apps, which run the app on example inputs and grade its outputs, are typically built just ahead of a change. Three common triggers are a migration to a new model, a rewrite of a prompt, and the addition of a tool. In each case the developer needs to know whether the change helped, and the eval supplies that measurement. The `claude-api` skill covers this situation with its `/claude-api build-eval` command.